**Is there a special group ID for the RBAC group default?**

*I want to edit the default for RBAC groups in Claude Code managed settings. My guess was to call `rbac_groups.set` with some reserved ID. What should I pass in the Anthropic Python SDK?*

The default has its own beta sub-resource, `rbac_group_default`, and no group ID is involved:

```python
default = client.beta.organization.claude_code.managed_settings.rbac_group_default
current = default.retrieve()
changed = default.update(**params)
```

`retrieve` takes no arguments and sends GET /v1/organizations/claude_code/managed_settings/rbac_group_default. `update` sends POST to the same path with keyword parameters only. Both return `BetaClaudeCodeRBACGroupDefaultManagedSettings`. The write method here is named `update`, whereas settings for an individual RBAC (role-based access control) group are written with `rbac_groups.set(rbac_group_id, **params)`.